`bundle_domain_id` is the field that reports which Claude Tag domain entry, a Bundle's allow or block rule for hosts, was just deleted. The Claude Tag API is in beta for Claude Enterprise organizations only. Removing either kind of entry can widen Claude's access. In the Python SDK:

```python
client = anthropic.Anthropic()

deleted = client.beta.organization.claude_tag.bundles.domains.delete(
    "apr_01Tk7mWb4XcQ9dF2yLs8Vn3e",
    bundle_id="capp_011CZkZjLP1cWxj5EtMmdgbq",
)

print(deleted.bundle_domain_id)
```

The confirmation has this shape:

```json
{
  "type": "bundle_domain_deleted",
  "bundle_domain_id": "apr_01Tk7mWb4XcQ9dF2yLs8Vn3e"
}
```